List Deployments is an endpoint in the Managed Agents beta of the Claude API, called as `GET /v1/deployments`. It returns Managed Agents deployments as a paginated list: each response holds one page of deployment objects plus a cursor for the next page. Anthropic's example requests for this endpoint send the beta header `anthropic-beta: managed-agents-2026-04-01`.

```bash
curl https://api.anthropic.com/v1/deployments \
    -H 'anthropic-version: 2026-10-21' \
    -H 'anthropic-beta: managed-agents-2026-04-01' \
    -H "Authorization: Bearer $ANTHROPIC_API_KEY"
```